`web-fetch` is a subagent built into Claude Code whose job is to read web pages for Claude. A subagent handles a task in its own context window. When Claude needs a page, it calls the Agent tool and passes `web-fetch` two things: the URL and a question about the page. The subagent then calls the WebFetch tool, reads the page, and sends the answer back to Claude.